**Questions and answers about the quizzes in "Claude with Google Cloud's Vertex AI"**

*How many quizzes does this Claude Academy course contain?*
There are nine. Eight of them close a topic module, and the ninth is the final assessment quiz.

*Which modules have a quiz?*
Every topic module does: Accessing Claude with the API, Prompt evaluation, Prompt engineering techniques, Tool use with Claude, Retrieval Augmented Generation, Features of Claude, Model Context Protocol, and Agents and workflows.

*What is quiz 2 of 9, and how long is it?*
It is the quiz on prompt evaluation, listed at 3 minutes.

*What should I review before taking it?*
Go back over the "Prompt evaluation" module that it concludes. The lessons there treat a typical eval (evaluation) workflow, generating test datasets, running the eval, model based grading and code based grading.

*I wanted lessons on writing prompts and did not find them before quiz 2. Where are they?*
They come next. "Prompt engineering techniques" follows the prompt evaluation module, and it teaches being clear and direct, being specific, structuring with XML tags and providing examples. That module has a separate quiz at its end.

*Does the course offer any recognition for completing it?*
Yes. A completion badge is offered, and it is listed after the final assessment quiz.